**Worked example: a first session with Claude Code**

Priya's company has just given engineering access to Claude Code. It is an AI coding agent rather than autocomplete or a chat window: it reads the actual codebase and works through tasks end-to-end, including debugging, refactors, tests and PRs. It edits files, runs commands, and asks permission before anything risky.

She has two ways to get going. The first needs no separate install of Claude Code, because it is built into Claude Desktop: she downloads Claude Desktop, signs in with her company account, and opens the Code tab. The second is the terminal, which she prefers. She installs, changes into her repository, and starts the agent:

```
curl -fsSL https://claude.ai/install.sh | bash
cd <your-repo>
claude
```

Her first command inside the session is `/init`, which she runs once. Claude reads the project and writes a `CLAUDE.md` file that records its build commands and conventions, so she can stop re-explaining the basics.

With setup done, she picks from three starter prompts suggested for new users working in their current repo:

- "The test in [file] is flaky — figure out why and fix it"
- "Walk me through how [module] handles [X]"
- "Look at my working diff and tell me what's risky before I push"

The bracketed words are placeholders for real names from the project. Priya's repository has an unreliable test in `auth_test.go`, so she types "The test in `auth_test.go` is flaky — figure out why and fix it" and hands Claude Code a task that she needed done anyway.